Connected over SSH to the Mac mini in her office, an iOS developer signs in to Claude Code and later spots a file at `~/.claude/.credentials.json`. She had expected a Mac to keep the login somewhere else.

On macOS, Claude Code normally stores credentials in the encrypted macOS Keychain. If the Keychain rejects the write, which happens for example when it's locked in an SSH session, Claude Code falls back to `~/.claude/.credentials.json` with file mode `0600`. That is the same storage it uses on Linux, and it explains the file she found.

The fallback doesn't cover every login. A Claude Console login that creates an API key fails for as long as the Keychain isn't writable. If she switches to that kind of sign-in, she must make the Keychain writable before trying it.